**Q: My PR to anthropic-sdk-rust mostly touches tests, so I figured I'd give its `.changelog/` entry the type `test`. That's a normal Conventional Commits type, so it should pass CI, shouldn't it?**

It will fail. The repository's CLAUDE.md says `test` and `ci` are hidden commit types, and CI fails a PR whose entry has one, with or without a `!`. An entry's type must be one of `feat`, `fix`, `perf`, `revert`, `chore`, `docs`, `style`, `refactor` or `build`.

Separately, a change users will notice gets a changelog note even when it fixes a bug, so it must not have a hidden type. Rejecting input that used to be accepted is one such change, and so is a different error type.